A bike-share operator's deployment script, written in Python, must make the fleet-maintenance Claude plugin mandatory for the entire company. The Plugins API (Claude Enterprise organizations only) handles this with an organization-wide installation setting, the value that says who can use an organization-owned plugin. In the Python SDK, the first argument is the target, here `"organization"`:

```python
client = anthropic.Anthropic()

setting = client.organization.plugins.installation_settings.update(
    "organization",
    plugin_id="plugin_01Hq3vX8kZcN2mB7pR4tY9wL",
    installation_preference="required",
)

print(f"plugin_id: {setting.plugin_id}")
print(f"installation_preference: {setting.installation_preference}")
```

The call needs an Enterprise Admin API key with the `write:plugins` scope, created in the organization that holds the plugin. It has a lasting effect: the plugin stops inheriting its marketplace's default setting, and it returns to that default only when the organization-wide setting is removed. Any group that has its own setting keeps that setting instead of `required`.